**My shell scripts have cleanup handlers. When I stop or remove a background Claude Code session, do they get a chance to run, or is the process killed outright?**

They get a chance to run on Claude Code 2.1.160 and later. That release, from June 2, 2026, improved background-session teardown so that running shell subprocesses are sent SIGTERM before SIGKILL. Sending SIGTERM first is what allows cleanup handlers to run. The improvement applied to teardown through `claude rm` and `stop`, and also to idle reap, where an idle background session is torn down. SIGKILL still comes after SIGTERM in the sequence.